**Q: How do I tell the Claude Security plugin to dig deeper? I've been looking around Claude Code for where the depth gets set.**

Name the level in your request at the Claude Code prompt. The setting is called scan effort, and it controls how deep a scan goes. Its levels are `low`, `medium` (the default), and `high`.

To scan part of your codebase at `high`:

```text
/claude-security scan my public API code at high
```

To scan the changes on your branch at `high`:

```text
/claude-security scan my branch at high
```

At `high`, the plugin does what `medium` does and then hunts further for vulnerabilities in the same code. Keep in mind that the token cost of a codebase scan grows with the scan effort.